**Q: I want my one-click action in the Email Agent Demo to have AI read an email and pull out the key info. How do I call that from the handler?**

Call `context.callAgent<ResultType>()`. In Anthropic's Email Agent Demo, this method of `ActionContext`, the object passed to an action's handler, is how actions do AI-powered processing. It takes a `prompt`. Three further fields are optional: `systemPrompt`, `tools` (a list such as `["Read", "WebSearch"]`) and `maxTokens`. The value 2000 below is the one used in the action-creator skill's example.

```typescript
const analysis = await context.callAgent<ResultType>({
  prompt: "Analyze this email and extract key info...",
  systemPrompt: "You are an expert at...",  // Optional
  tools: ["Read", "WebSearch"],              // Optional
  maxTokens: 2000                            // Optional
});
```